A `policyHelper` is an executable, named in an MDM policy or managed settings file, that Claude Code runs at startup to compute managed settings. When it outputs managed settings, that output replaces most settings in the policy or file. Administrators who use one should copy the values of four login keys into its output so they still apply: `forceLoginOrgUUID`, `forceLoginMethod`, `forceLoginGatewayUrl` and `gatewayInternalNetworks`.